At a tutoring startup, Andre glues the current course unit onto every learner question with string concatenation, and he keeps session names in a separate spreadsheet.

The Python Agent SDK (`claude-agent-sdk`) has a hook event for submitted prompts, `UserPromptSubmit`. The callback reads the text from the input field `prompt` and may answer under `hookSpecificOutput` with a `UserPromptSubmitHookSpecificOutput`. Its `hookEventName` is `"UserPromptSubmit"`, and it accepts three optional fields: `additionalContext` (a string), `sessionTitle` (a string) and `suppressOriginalPrompt` (a boolean). Andre needs the first two and omits the third.

```python
from typing import Any
from claude_agent_sdk import ClaudeAgentOptions, HookMatcher, HookContext


async def tag_prompt(
    input_data: dict[str, Any], tool_use_id: str | None, context: HookContext
) -> dict[str, Any]:
    return {"hookSpecificOutput": {
        "hookEventName": "UserPromptSubmit",
        "additionalContext": "Current unit: fractions",
        "sessionTitle": input_data["prompt"][:40],
    }}


options = ClaudeAgentOptions(
    hooks={"UserPromptSubmit": [HookMatcher(hooks=[tag_prompt])]}
)
```